**Q: Okay, I deleted my Claude API key because I was worried someone else had a copy. My little project still needs to call the API, though. How do I get another key?**

Click the "Create key" button on the API keys page of the Claude Console, at platform.claude.com/settings/keys. It's the same page where you deleted the old key, and you reach it by logging into your Claude Console account. The button generates a new Claude API key. Once you have it, save it somewhere secure, such as a secrets management system, and avoid keeping it in version control. Should you keep seeing suspicious API activity after the swap, contact Anthropic's Support team.